The long-task context prompt is a sample instruction that encourages Claude to use its context fully and to complete components efficiently before moving on. It asks for clear planning, permits spending the whole output context, warns against running out with significant uncommitted work, and asks for systematic progress to the end. Anthropic offers it for current Claude models, including Claude 4.6 and later models and Claude Haiku 4.5.

```text
This is a very long task, so it may be beneficial to plan out your work clearly. It's
encouraged to spend your entire output context working on the task - just make sure you
don't run out of context with significant uncommitted work. Continue working
systematically until you have completed this task.
```